A flight-operations tool has a button that sends Claude a prewritten message asking for weather in several cities. The developer wants this particular request to fetch every city at once, without touching the shared system prompt.

On the Claude API, parallel tool use means Claude issues several tool calls in a single response, and the wording of an individual user message can encourage it. The button currently sends:

```text
What's the weather in Paris? Also check London.
```

A better phrasing asks for both together:

```text
Check the weather in Paris and London simultaneously.
```

The message can also state the request outright:

```text
Please use parallel tool calls to get the weather for Paris, London, and Tokyo at the same time.
```

This kind of targeted prompting raises the likelihood of parallel calls on all Claude models.